Mei, a controller, notices that her team spends the first morning of close downloading reports from one system after another just so Claude Cowork has something to read. She would like Cowork to reach those systems itself, and she wants to stay the one who decides what it may touch.

Connectors are the Cowork feature for this. A connector links Cowork to one of her tools so it can work directly with that system, and Cowork is more powerful when it does. She sets them up by navigating to Customize → Connectors in Cowork and connecting the tools she needs; for an intercompany reconciliation, those include NetSuite, Microsoft 365 and, optionally, Google Drive. Permissions and access remain under her control as the user, so Mei decides what Cowork is able to reach.